**Organization level and workspace level in the Claude Admin API**

The Admin API manages an Anthropic organization and the workspaces inside it, and some concepts exist at both levels. The workspace-level version nests under `/v1/organizations/workspaces/{id}/`, and its Python SDK accessor nests under `client.beta.organization.workspaces`. (The SDKs have included the Admin API since the releases of August 26, 2026.)

*Workspaces themselves.* The resource at `/v1/organizations/workspaces` has five SDK methods: `create`, `retrieve`, `list`, `update` and `archive`. The `ant` CLI command `ant beta:organization:workspaces` lists four of them and leaves out `retrieve`.

*People.* The noun changes with the level. Members of the organization are called `users`: the path is `/v1/organizations/users`, the accessor is `client.beta.organization.users`, and the methods are `list`, `update` and `remove`. Members of a workspace are called `members`: the path is `/v1/organizations/workspaces/{id}/members`, the accessor is `client.beta.organization.workspaces.members`, and the methods are those three plus `add`.

*Rate limits.* Here the noun stays the same and the arguments differ. `GET /v1/organizations/rate_limits` covers the whole organization, and `GET /v1/organizations/workspaces/{id}/rate_limits` covers one workspace. With `client` as a default Python SDK client, the two call shapes are:

```python
# whole organization: model and group_type arguments
client.beta.organization.rate_limits.list(model=..., group_type=...)

# one workspace: its ID
client.beta.organization.workspaces.rate_limits.list(workspace_id)
```

From a terminal, the equivalents are `ant beta:organization:rate-limits list` and `ant beta:organization:workspaces:rate-limits list`. Both lists support pagination, so a single response may not be complete. On API version `2026-10-21`, the responses carry `group.type` in place of the old `group_type` field, while the `group_type` query parameter is unchanged.